"Why do I need to sign anything just to submit a small improvement?" a freelance developer asks after preparing a patch for Claude for Legal. The project's Individual Contributor License Agreement v2.2 gives the reason. Anthropic, PBC must have a signed Contributor License Agreement (CLA) on file from each Contributor, indicating agreement with the license terms. The stated purpose is to clarify the intellectual property license granted with Contributions from any person or entity. According to the agreement, it exists for the developer's protection as a Contributor and also for the protection of Anthropic and its users. The requirement is worded to cover each Contributor, so the developer signs the CLA and Anthropic keeps it on file.